**Changing the URL and key is not enough for Responses API code**

A project may update its base URL, key and model name for Claude and still be unable to run, if its calls go to OpenAI's Responses API (`POST /v1/responses`). Anthropic's OpenAI SDK compatibility layer does not support that endpoint. Such calls have to be rewritten for the generation endpoint that the layer does serve, which is Chat Completions (`POST /v1/chat/completions`).